Antibody or peptide design relies on different tools from miniprotein binder design, which is one reason a project may fall outside the scope of Anthropic's binder skill for Claude Code. A project is likewise a poor fit when the domain of interest has no experimental structure, when the target or purpose lies beyond the use case the user declared, or when the user only wants an orderable sequence and will not review the models. These exclusions are listed in the guide to `binder-gauntlet`.